An on-demand compaction loop (Claude API beta `compact-2026-09-04`) sums the last response's input and output tokens after each turn, because the next request also sends the reply. If the total passes a limit near the real input budget and another turn is coming, it requests a summary with the same model and system prompt. It checks `stop_reason` first, then replaces the history. Without a summary, the history stays and the loop asks again after the next turn. In this Python excerpt, `QUESTIONS` lists the user turns.

```python
conversation_tokens = response.usage.input_tokens + response.usage.output_tokens
if conversation_tokens > COMPACT_AT_TOKENS and turn < len(QUESTIONS):
    summary = client.beta.messages.create(
        model="claude-opus-5-6",
        max_tokens=16000,
        system=SYSTEM,
        betas=["compact-2026-09-04"],
        messages=history,
        compaction={"type": "summarize"},
    )
    if summary.stop_reason == "compaction":
        history = [{"role": "assistant", "content": summary.content}]
```